**Still on Opus 4.7: can it return compaction blocks?**

*Somebody told me on-demand summaries start with the 5-series models. We haven't migrated yet.*

They were mistaken. `claude-opus-4-7` supports on-demand compaction, the Claude API beta (header `compact-2026-09-04`) in which your application requests a conversation summary by sending `"compaction": {"type": "summarize"}`. Four models from the 4.x line are on the supported list:

- `claude-opus-4-6`
- `claude-opus-4-7`
- `claude-opus-4-8`
- `claude-sonnet-4-6`

That makes three Opus versions and one Sonnet version, and no other 4.x model is listed. To confirm support for a given model from code, call the Models API with the beta header and read that model's `capabilities.compaction`.